**Q: Two of our departments have separate Claude organizations and both added the same GitHub repo to PR Steward. I figured that was fine, but now it posts `this repository has PR Steward enabled in more than one Claude workspace`. What now?**

That comment is one that PR Steward, Claude Code's pull request feature, posts when it can't start, and the double setup is the cause. The repository should have PR Steward enabled in one Claude organization only. Ask the Owners or Claude Ship admins involved to decide which Claude organization keeps the repository, and then to remove it from all the others.